**Get Token Usage By Dimension on Google Cloud (Anthropic managed)**

On Google Cloud (Anthropic managed), the beta Get Token Usage By Dimension endpoint is reached through `claude.googleapis.com`. The URL includes the Google Cloud project, the `global` location and the `claudeOrganization/invoke` segment, followed by the usual path `/v1/organizations/analytics/usage`. The Bearer token is an access token printed by `gcloud auth application-default print-access-token`.

```bash
curl -G https://claude.googleapis.com/v1/projects/$ANTHROPIC_GOOGLE_CLOUD_PROJECT/locations/global/claudeOrganization/invoke/v1/organizations/analytics/usage \
    -H 'anthropic-version: 2026-10-21' \
    -H 'anthropic-beta: analytics-usage-cost-2026-08-24' \
    -H "Authorization: Bearer $(gcloud auth application-default print-access-token)" \
    -d 'starting_at=2026-09-01T00:00:00Z'
```